`allowed_callers` without `"direct"` changes how Claude is steered toward a tool in the Claude API. The `"direct"` value is what lets the model call a tool itself in a `tool_use` block, and it is the default when the property is absent. An array that names just the code execution caller guides Claude to call the tool only from within code execution, meaning from code running in a `code_execution_20260120` or later sandbox:

```json
"allowed_callers": ["code_execution_20260120"]
```